**When would I actually use the `--beta` flag on `drop_block_probe.py`?**

Only when your production requests carry some other beta that the replay should carry too. The probe, which tests whether the Claude API drops thinking blocks after a history edit on preserved-thinking models like Claude Fable 5.1, always sends `thinking-binding-controls-2026-08-01` by itself. You never supply that value, and on the Claude API the bare command is enough. For an additional beta, append the flag:

```text
python3 shared/preserved-thinking-migration/drop_block_probe.py --self-test --model <the target model id> --yes --beta <value>
```

Sending the beta doesn't guarantee that it arrives. A gateway or proxy that drops the `anthropic-beta` header stops the check from running, and the self-test then prints `NOT WIRED`.